The `computer` toolset in the Claude Messages API, identified by `toolset_name: "computer"`, includes six mouse tools among its members: `left_click`, `left_mouse_down`, `left_mouse_up`, `middle_click`, `mouse_move` and `right_click`. A call to any of them is described by a tool use block type specific to that tool.

```
left_click       ComputerLeftClickToolUseBlock
left_mouse_down  ComputerLeftMouseDownToolUseBlock
left_mouse_up    ComputerLeftMouseUpToolUseBlock
middle_click     ComputerMiddleClickToolUseBlock
mouse_move       ComputerMouseMoveToolUseBlock
right_click      ComputerRightClickToolUseBlock
```